**When Claude declines to act on a tool's output**

A translation workflow on the Claude API retrieves a paragraph with a tool, and the application tacks "render this in French" onto the retrieved text before returning it. Claude refuses to act on it. The likely explanation is placement rather than wording. Training leads Claude to regard instructions that arrive in tool results as third-party content that is potentially untrusted, and the developer's sentence was delivered inside the `tool_result` block. This symptom is known as Claude flagging a tool result as prompt injection; the remedy is to send the sentence outside the result.